**After a dozen refreshes for the same Claude user, do I end up with a dozen separate links to clean up?**

You have one. In signing in with Claude (a Beta Service), a sign-in connection is the record of the lasting link between your app and a user's Claude account. Anthropic makes it when the user signs in and approves offline access. The tokens from that sign-in belong to the connection, and so do the tokens from each refresh that follows.

For sign-ins that ask only for sign-in scopes, two more rules apply. The connection belongs to the individual user and not to an organization, and a user can hold at most one sign-in connection with a given app.